While comparing three official Model Context Protocol (MCP) extensions, an integration consultant once noticed that each described its maturity differently, and he could not tell a client which ones were settled.

That confusion motivated SEP-3392 (created 2026-09-25). Under SEP-2133, an Extensions Track SEP was the only gate, and maintainers could then change an official extension at any time without Core Maintainer review. The labels in use were undefined:

- `ext-auth` used `specification/stable/` and `specification/draft/`.
- `ext-tasks` labelled its schema snapshots "Stable" and "Development".
- `ext-skills` published `specification/stable/`.

Being official therefore carried no stability signal. SEP-3392 defines the stages Experimental, Beta and Stable, each shown by a directory under `specification/`. The consultant can report an MCP extension's stage along with the stability that stage defines.